**Q: I cloned an unfamiliar repo. If I run Claude Code with `-p` in it, I'll still get the "do you trust this folder" check first, won't I?**

You won't. The workspace trust dialog appears in interactive sessions, when you start Claude Code in a folder you haven't trusted. Model Context Protocol (MCP) servers defined in a project's `.mcp.json` have a separate approval prompt of their own, which some sessions skip. A `-p` session shows neither the trust dialog nor the `.mcp.json` server approval prompt. Before running `-p` in a repository you don't know, check the Claude Code documentation on what runs before you trust a folder, which lists what a repository's files can run there.